The `claude` command, run inside a directory, gives Claude Code access to the project there: the files in that directory and in its subdirectories. Files located elsewhere may also be reachable, depending on the permission mode in use. Claude Code additionally gains access to the git state, which covers the current branch, uncommitted changes, and recent commit history.